The README of the CoCounsel Legal plugin for Claude gives three example use cases that build on one another. The first is: "Research how California courts have treated non-compete agreements for executive employees since 2020." The second returns later and asks Claude to retrieve the full report from that earlier California research. The third is a follow-up: "how does Texas law differ on executive non-competes for the same period?"